**Private key format for the self-hosted Agent Proxy**

A private key stored for Claude Code's self-hosted Agent Proxy, for OAuth 2.0 client credentials or JWT bearer, is the unencrypted key's PEM text, base64-encoded with no line breaks. Use an RSA key of 2048 to 4096 bits in PKCS #1 or PKCS #8 form. Client credentials also accept an EC key on P-256, P-384, or P-521 in SEC 1 or PKCS #8 form. Encode the key with the command for your system:

```bash
base64 -w0 <key-file>   # Linux
base64 -i <key-file>    # macOS
```